**The `mcpServers` key in Claude for Desktop**

`mcpServers` is the key in `claude_desktop_config.json`, the Claude for Desktop configuration file, under which Model Context Protocol (MCP) servers are added. Each server appears under it by name. The app shows its MCP UI elements only when at least one server is properly configured. A configuration with one server called "weather" on macOS or Linux looks like this:

```json
{
  "mcpServers": {
    "weather": {
      "command": "/ABSOLUTE/PATH/TO/PARENT/FOLDER/weather/target/release/weather"
    }
  }
}
```